Vault credentials of the types `mcp_oauth`, `static_bearer` and `environment_variable` are subject to a 403 from `limited` cloud sandboxes in Claude Managed Agents (beta). The error covers creating an `mcp_oauth` or `static_bearer` credential or updating its `auth` with no `refresh` block, and creating an `environment_variable` credential or updating its `auth`. In C# and Go the names are `Auth` and `Refresh`. Another organization's key meets the error in stages from December 14, 2026, while for the session's organization's key it starts at a later date.